**Q: My bot has no window, so I can drop the message pump from my Zoom Video SDK program on Windows, can't I?**

Keep it. The Zoom plugin's Windows example in Anthropic's knowledge-work-plugins repository marks the message loop as critical: "Without this, callbacks will NEVER fire!" Its loop runs until the global flag `g_exit` is true. Each pass drains pending messages with `PeekMessage`, passes them through `TranslateMessage` and `DispatchMessage`, sets the exit flag on `WM_QUIT`, and sleeps 10 milliseconds to avoid busy-waiting.

```cpp
MSG msg;
while (!g_exit) {
    while (PeekMessage(&msg, NULL, 0, 0, PM_REMOVE)) {
        if (msg.message == WM_QUIT) {
            g_exit = true;
            break;
        }
        TranslateMessage(&msg);
        DispatchMessage(&msg);
    }
    std::this_thread::sleep_for(std::chrono::milliseconds(10));
}
```